Rafael has spent months refining the tools for his publishing company's editorial agent. He would like slow calls to stop blocking Claude, but he worries that this means rewriting every tool or permanently labeling each one as slow or fast.

Neither step is needed with async tools, which Anthropic launched on December 9, 2026. Developers can keep their existing tool definitions and decide, call by call, which results to send later. The choice belongs to the individual call rather than to the tool as a whole. Rafael's application could return the result of a short archive search in the usual way, and for a much larger search with the same tool it could tell Claude that the result is coming later, so Claude can move on to other work.